**Live meeting media versus stored media in Zoom integrations**

Whether the media is live or already saved decides the route in the partner-built Zoom plugin from Anthropic's knowledge-work-plugins repository. A project that needs a transcript of media that has been uploaded or stored, using AI Services Scribe, is directed to the `scribe` skill. One that needs audio, video or transcripts live from meetings is directed to `zoom-rtms` instead. The cross-product reference skill `zoom-general` defines this split.